**We just turned on auth for our internal MCP server. Does `streamable_http_client(MCP_SERVER_URL)` send any credentials?**

No. That bare Python call connects without authentication. When an MCP server is wrapped as custom tools for Claude Managed Agents (beta), credentials for the server are configured on the MCP transport, and in Python that means the `http_client` you hand to it.

Other languages use their own option: `requestInit` in TypeScript, `HTTPClient` in Go, `AdditionalHeaders` in C#, `.customizeRequest()` in Java, `.custom_headers()` in Rust, and `headers` in both PHP and Ruby. Remember that two programs connect to the server, the script that declares the tools on the agent and the self-hosted worker that serves them, so check the transport in each.